# Dividing error handling between driver and caller in a streaming agent

An application on the beta browser toolset (Anthropic Python or TypeScript SDK) has two places to handle failure: inside the driver's members, the methods that perform browser actions, and around the tool runner, which runs the agentic loop.

**Inside members.** Catch exceptions and raise `ToolError` (throw it in TypeScript) with your own sentence. Claude reads it as an error result and the run goes on. An ordinary exception that escapes also lets the run go on, but Claude then reads the exception's own text, formatted as `ClassName: message` in Python or `Error: message` in TypeScript, and the SDK doesn't hide local paths in it.

**Around the runner.** `ToolsetUsageError` is the third outcome: Claude reads nothing and the run stops. The SDK raises it for a configuration error, a misuse of the SDK during a call, or a call after `close`, and also when the driver's `_browser_state` (`browserState`) method raises. The runner lets it pass to your code. So does `tool_result` (`toolResult`), the method for answering calls in a hand-written loop.

**What streaming changes.** Passing `stream=True` (`stream: true`) means that each pass over the runner yields a stream rather than a message. Adding `run_tools_eagerly=True` (`runToolsEagerly: true`) allows browser or computer calls to start before the response ends.

**What it doesn't change.** Suppose Claude writes a click, a typing action and a screenshot in one turn. The toolset runs them singly and in that order. If the click fails, the toolset's two later calls in that turn don't run. The added risk is that a started call can't be undone if the response is cut off or your loop exits early.